**Checking a weekly job in the browser**

Priya edits a trade newsletter and has set an agent to gather stories every Monday morning. Now she wants to see her recurring jobs on a web page and open the one she just made.

In Claude Managed Agents (CMA), a job that repeats on a clock is a scheduled deployment. The CMA API reference in the launch-your-agent Claude Code skill gives the Console's deployments list, which includes a cron builder for schedules, and marks this address as documented:

```
https://platform.claude.com/workspaces/<workspace>/deployments
```

A created deployment follows the same pattern with its ID added:

```
…/deployments/<DEPLOYMENT_ID>
```

That second link carries a caution: the reference says to confirm it on first click. Priya fills in `<workspace>` with her API key's workspace (or `default` if the key lives in the default workspace) and checks that the link opens her Monday deployment.